An attorney covering for a colleague on leave at a software company needs to pick up a letter that arrived last month. He wants the original, whatever analysis was done, and any reply that was drafted.

With the litigation-legal plugin from Anthropic's anthropics/claude-for-legal repository, all three sit in one folder named with a slug, a short identifier for the item:

```
inbound/
├── _README.md
└── [slug]/
    ├── incoming.pdf
    ├── triage.md
    └── response-v1.docx
```

`incoming.pdf` is the original, which may instead be an .eml or .docx file, or a link or pointer to it. `triage.md` is the analysis, covering scope, merit, options and recommendation. `response-v1.docx` is the drafted response and exists only if the company responds; as the draft is iterated, v2 and v3 follow. He reads the triage and then looks for the latest numbered draft.